**Q: I'm new to this plugin's files. What is the "ledger-card" thing, and what do the boxes on a page look like?**

The ledger-card pattern is the name that the artifact style guide of Anthropic's Small Business plugin gives to its page layout. Content sits in bordered panels. Each panel uses the `--paper-raised` color token, meant for card surfaces, on top of `--paper`, the page background. A one-pixel border in the `--line` color outlines it.

```css
.panel {
  background: var(--paper-raised);
  border: 1px solid var(--line);
  border-radius: 6px;
  padding: 1.5rem;
}
```

Corners are rounded by 6px. The guide describes this as "a slight, deliberate radius", as opposed to putting `rounded-lg` everywhere by default. Inside the border, the panel has 1.5rem of padding.